The Messages API advisor tool (type `advisor_20260301`, in beta) keeps its failures contained. This tool lets an executor model, the faster model doing the task, consult a higher-intelligence advisor model in the middle of generation. When that consultation fails, the error is delivered to the executor inside the `advisor_tool_result` block. The executor reads it and goes on with the task without further advice, and the request itself does not fail.